# Worked example: cloud-only dependency installs in Claude Code

A repository has npm and pip dependencies that should be installed in Claude Code cloud sessions but left alone on developers' laptops. The approach pairs a SessionStart hook, a command Claude Code runs after launch, with a script that detects where it is running. It applies to cloud sessions outside a project's threads, since a project's cloud threads don't run repository hooks.

The hook goes in the repository's `.claude/settings.json`:

```json
{
  "hooks": {
    "SessionStart": [
      {
        "matcher": "startup|resume",
        "hooks": [
          {
            "type": "command",
            "command": "bash \"$CLAUDE_PROJECT_DIR\"/scripts/install_pkgs.sh"
          }
        ]
      }
    ]
  }
}
```

The `matcher` selects the `startup` and `resume` events. `$CLAUDE_PROJECT_DIR` expands to the repository root, so the working directory doesn't affect whether the script is found.

The script is `scripts/install_pkgs.sh`:

```bash
#!/bin/bash

if [ "$CLAUDE_CODE_REMOTE" != "true" ]; then
  exit 0
fi

cd "$CLAUDE_PROJECT_DIR" || exit 1
hashes=node_modules/.install_pkgs.sha256

if ! sha256sum --check --status "$hashes" 2>/dev/null; then
  # Delete the old hashes first, so a failed install runs again next time
  rm -f "$hashes"
  if npm install; then
    sha256sum scripts/install_pkgs.sh package.json package-lock.json > "$hashes" || rm -f "$hashes"
  fi
fi

# pip skips requirements that are already satisfied
pip install -r requirements.txt
exit 0
```

A cloud VM sets `CLAUDE_CODE_REMOTE` to `true` and a local machine never does, so the first block ends the script on a laptop. The hash check skips `npm install` while the three hashed files match the last successful install.

To verify, start a cloud session and ask Claude to show `node_modules/.install_pkgs.sha256`, which should list three hashes. If it's missing, have Claude run `npm install` and report the error. Add any other file that `npm install` reads, such as `.npmrc`, a workspace's `package.json`, or a `postinstall` script's inputs, to the `sha256sum` command that saves the hashes. Otherwise old packages remain after that file changes.